**Q: A skill I shared with our whole company using "Share with organization" is still visible to me in Claude, but coworkers say it vanished. Do I need to resubmit it for approval?**

Probably not. Check whether **Publishing** is "Off" in the "Policy" tab of Organization settings > Plugins & skills. On Claude Team and Enterprise plans, skills shared with everyone under the older **Share with organization** setting are hidden while Publishing is off, except from their authors, which matches what you're seeing.

Once Publishing is switched to "Requires review" or "Open," those organization-wide shares become visible to everyone again without going through review. The exception is a skill that failed a security scan, which stays blocked.